**Q: Two oddities with usage tag headers in Claude Desktop on 3P: my tag with header `X.Client` isn't working, and on another tag the gateway logs `Z%C3%BCrich` instead of `Zürich`. What's happening?**

The dot causes the first problem. A tag's `name` may contain dots, but its `header`, the request header that carries the value to your model provider, allows only up to 64 letters, digits, hyphens, and underscores. Claude Desktop ignores a tag whose `header` has any other character, so rename it to something like `X-Client`.

The second is expected. Claude Desktop percent-encodes characters outside printable ASCII in the header value, so `Zürich` arrives as `Z%C3%BCrich`. Usage tags are in beta, and the `header` field requires Claude Desktop 19.28495.1 or later.